Marcus, a sales trainer, wanted something to show on the meeting-room screen during onboarding. What he got from Claude was a canvas of screens laid side by side, and he can't find a Present button anywhere.

He is looking at a Claude Design design, where each screen sits on its own artboard. Decks are a separate kind of artifact, called Claude Slides, and artboards with no Present button mean he received a design rather than a deck. The fix is in the wording of the request: Marcus asks for slides or a deck. He keeps the work he already has, because Claude can turn a design into a deck in the same conversation. A message such as "Turn this design into a deck" asks for exactly that.